**What fills the disk, and what breaks when it is full**

Uncapped logging of allowed requests is one way the disk can fill in the openshell-policy reference of anthropics/claude-quickstarts. Another is the `gateway_draft` line that the ledger gains for each connection to a host named by no rule; those lines are not counted by the circuit breaker that stops sessions after rejected proposals. Once space runs out, the kill switch `agentpolicy stop` can still halt running sandboxes, while everything else that writes the ledger fails. The README's advice is to monitor, and to keep on a separate volume, the `state/` directory.